Trying the two sandboxing features that Anthropic announced for Claude Code on October 8, 2025 took one step each, according to the announcement. To run Claude Code in an isolated cloud sandbox, known as Claude Code on the web, users were sent to claude.com/code. To let Claude run bash commands inside defined limits with fewer permission prompts, users were told to start the sandboxed bash tool with this command:

```
claude --sandbox
```